**`MyVideoProcessor`: the basic `VideoProcessor` pattern**

`MyVideoProcessor` is the basic example of a `VideoProcessor` subclass in the Zoom plugin's Video SDK Web reference (anthropics/knowledge-work-plugins). `VideoProcessor` modifies frames before the Zoom Video SDK for Web transmits them. The constructor takes `(port, options)` and hands both to `super`. Its `processFrame(input, output)` method gets a 2D context from `output`, draws the original frame, adds a text overlay and returns `true`.

```javascript
// video-processor-worker.js
class MyVideoProcessor extends VideoProcessor {
  constructor(port, options) {
    super(port, options);
  }

  processFrame(input, output) {
    const ctx = output.getContext('2d');
    ctx.drawImage(input, 0, 0);
    ctx.fillStyle = 'white';
    ctx.font = '24px Arial';
    ctx.fillText('Live', 20, 40);
    return true;
  }
}
```